An engineer troubleshooting a production failure with Claude should not be stopped by a cap sized for ordinary work, and the extra allowance should not outlast the emergency either. A Claude Enterprise organization handles both concerns by lifting the cap at the incident's start and reverting it once the incident has closed. Before lifting anything, the automation checks the incident management system, for example for a live incident ID with that engineer assigned. The cap changes themselves are made through the Spend Limits API.